`org_uuid` is the only path parameter of the Claude Compliance API endpoint `GET /v1/compliance/organizations/{org_uuid}/users`, known as List organization users. It is a string, and its value is the UUID of the organization whose members should be listed. The endpoint's other parameters, `limit` and `page`, go in the query string rather than in the path.